**Polling that slows down when a PR goes quiet in Claude Code**

Frequent checks help while a pull request is busy or a build is about to finish, and fewer are needed once nothing is pending. Claude Code can adapt this way: Claude sets the next wait anywhere from one minute to one hour, then shows that delay and its reasoning as each iteration ends. To get this behavior, leave the interval out of `/loop`, as in `/loop check whether CI passed and address any review comments`.